**I'm picturing this as Claude producing something that I then have to go and load into Autodesk Fusion before I can see it. Is that how the Fusion connector works?**

No. The Fusion MCP server, which links Claude to Autodesk Fusion, is built for real-time interaction. Commands go to an active Fusion session, and the results show up immediately in your design workspace. If you have Fusion open and ask Claude to create a primitive, the command is sent to that running session and you see the outcome there. The Autodesk Fusion listing in the Claude marketplace names this feature "Real-time interaction with Fusion". It relies on Fusion being installed and running locally.